A Ruby developer building a newsletter summarizer on Linux signs in from the terminal, and his command-line calls to Claude work. His app, though, acts as if it still had last month's login. He keeps his dotfiles in a custom location through `XDG_CONFIG_HOME`.

The Anthropic CLI (`ant`) and an SDK can read different folders. On Linux and macOS with `XDG_CONFIG_HOME` set, `ant` uses `$XDG_CONFIG_HOME/anthropic`, while the Python, Java, Ruby and PHP SDKs read `~/.config/anthropic/`. The SDK then misses the login made by `ant auth login`, or finds an older one in its own folder. A similar mismatch exists on Windows, where the PHP SDK before 1.11.0 reads a different folder from `ant`.

To line them up, he sets `ANTHROPIC_CONFIG_DIR` to the `Config dir` value that `ant auth status` prints.